When a user building a Vaadin 25 interface says "make it look good", the aim is a result that goes further than the default theme's styling. The Vaadin Skills plugin for Claude has a skill intended for requests like that one, which gives the agent guidance toward a polished, visually distinctive interface. Its name is `vaadin-frontend-design`.